**What is a `claude_plugin_archive_accessed` event?**

*These showed up in our Activity Feed, several for the same version. What triggers them, and why don't they include anyone's name?*

The Compliance API Activity Feed can record this event when a member-owned plugin's archive is downloaded through the Claude Enterprise Plugins API, at `GET /v1/organizations/plugins/{plugin_id}/versions/{version}/content`. Member-owned means the plugin belongs to an individual member, not to the organization.

The event refers to everything by ID: the API key that made the request (shown as `api_actor`), the plugin, its marketplace, the version, and the member who owns the plugin. Names are not part of it. Seeing several for one version is normal, because each repeated download can produce an additional event.